**Reference card: the two cost calls under `client.messages` (Claude API, TypeScript SDK)**

Both cost optimization strategies in `@anthropic-ai/sdk` live in the regular `client.messages` namespace, the one used for ordinary message requests.

| Strategy | Call | What it is for |
|---|---|---|
| Prompt caching | `client.messages.create` with `cache_control` | Paying less for context that is sent repeatedly |
| Token counting | `client.messages.countTokens` | Learning the likely input cost ahead of a request |

**Prompt caching.** The strategy is an extra field on a normal message request. For automatic caching, the field name is `cache_control` and the value is an object whose `type` is `"ephemeral"`:

```typescript
cache_control: { type: "ephemeral" },
```

**Token counting.** This strategy is a separate call, made before the message request. Its arguments are the model ID, the conversation and the system prompt:

```typescript
const countResponse = await client.messages.countTokens({
  model: "claude-opus-5-6",
  messages: messages,
  system: system,
});
```

Here `messages` is the array of turns that the application plans to send, and `system` is the system prompt that will go with them. The returned object carries the result in `input_tokens`, so `countResponse.input_tokens` is the number of input tokens in the planned request.

**Telling them apart.** A developer who asks "how large is this prompt, and what might its input cost?" needs `countTokens`. A developer who asks "how do I pay less for text that I resend on every call?" needs `create` with `cache_control`.